Claude Managed Agents is a beta product enabled by the `managed-agents-2026-04-01` header, and that status extends to monitoring and stopping self-hosted workers. Twenty models are supported, grouped here by family:

- Fable: `claude-fable-5-2`, `claude-fable-5-1`, `claude-fable-5`
- Mythos: `claude-mythos-5-2`, `claude-mythos-5-1`, `claude-mythos-5`, `claude-mythos-preview`
- Opus: `claude-opus-5-6`, `claude-opus-5-5`, `claude-opus-5`, `claude-opus-4-8`, `claude-opus-4-7`, `claude-opus-4-6`, `claude-opus-4-5-20251101`
- Sonnet: `claude-sonnet-5-6`, `claude-sonnet-5-5`, `claude-sonnet-5`, `claude-sonnet-4-6`
- Haiku: `claude-haiku-5-5`, `claude-haiku-4-5-20251001`